**Letting Claude Tag sessions call a host with a stored credential**

For Claude Tag sessions to reach particular hosts and paths with a credential attached, the credential is stored on a Bundle that those sessions use. Every HTTP method is then permitted to the credential's hosts and paths, and Claude Tag itself puts the credential on the requests. When the environment is Anthropic-hosted, Claude's fetch tool is excluded, as are API requests and Git operations on GitHub. The endpoint that stores it is Create Bundle Credential in Anthropic's beta Organization API:

```
POST /v1/organizations/claude_tag/bundles/{bundle_id}/credentials
```